**Knowledge base connector in the knowledge-work-plugins design plugin: which product?**

Notion is the one included. The design plugin in Anthropic's knowledge-work-plugins repository includes the Notion MCP server for its knowledge base category, which plugin files refer to with the placeholder `~~knowledge base`. A placeholder of this form stands for whatever tool the user connects in that category, so the plugin's workflows are not tied to Notion. Confluence, Guru and Coda are listed as other options, and any MCP server in the knowledge base category works in the same role.